Data analyst Hiro keeps many small projects inside one large directory. On claude.ai he chooses the subfolder for today's work, but the session never begins. Claude Code reports this failure in one of two forms: `Didn't start session <id>` followed by `(its folder was picked on claude.ai)`, or a session title that starts with `Couldn't start —` and mentions a picked folder.

The recovery has two steps, taken in order. Hiro first reads the whole message or title, because it sometimes names a fix, and when it does he follows that fix. Only if no fix is named does he use the fallback, which is to start a new session without picking a subfolder. Hiro's title mentions the picked folder and offers nothing more, so he starts a fresh Claude Code session and skips the subfolder choice.